Three plugins, three homes: that is Rafael's problem as the administrator of a Claude Code plugin marketplace. One plugin is a GitHub repository, one is on a self-hosted git server, and one is a folder deep in a large monorepo.

`marketplace.json` offers a git-based plugin source type for each. `github` takes `repo` in `owner/repo` form. `url` takes the `url` of any git repository. `git-subdir` takes `url` and `path`, and fetches that one subdirectory with a sparse checkout. All three also accept `ref` and `sha`.

```json
"plugins": [
  { "name": "review", "source": { "source": "github", "repo": "your-org/review" } },
  { "name": "audit", "source": { "source": "url", "url": "https://git.example.com/audit.git" } },
  { "name": "deploy", "source": { "source": "git-subdir", "url": "https://git.example.com/mono.git", "path": "tools/deploy" } }
]
```

Without a `ref` or `sha`, each entry follows its repository's default branch.